**Q: On my Windows PC, the Claude desktop app says "Code can't run on this computer yet." Does that mean Claude Science is dead until I sort it out?**

Not necessarily. Until you fix the problem, Claude Science (beta) runs code in the cloud, provided your organization allows that.

To get code running on your PC, select **See how to fix** on the **Code can't run on this computer yet** notice. What you need to do depends on the cause. You may have to reinstall the Claude desktop app or update your operating system. On Windows, the fix may be to turn on **Virtual Machine Platform** in **Windows Features** and then restart your computer.